`sandbox.enabled` and `sandbox.network.allowedDomains` are the Claude Code managed settings that drive sandboxing, which is OS-level filesystem and network isolation with domain allowlists. Administrators deploy them as organization policy that takes precedence over local developer configuration. Sandboxing covers a different layer from permission rules: Bash sandboxing can limit which hosts commands such as `curl` and `wget` reach, but it isn't a security boundary.